**Requested path and resolved file in Claude Code**

A link can make one path lead to a file stored somewhere else, which means the path Claude asks for and the file it ends up at may differ. Claude Code takes both into account when a request passes through such a link. The links in question are directory junctions on Windows and symbolic links on Windows, macOS, and Linux. Looking at both the requested path and the resolved file is how the Claude Code permission check treats symlinks.